Anthropic Sandbox Runtime (srt) includes pre-built static `apply-seccomp` binaries and pre-generated BPF filters for x64 and arm64. As a result, its Linux Unix socket blocking requires no compilation tools and no external dependencies at runtime. Those two architectures are fully supported, and others are not currently supported. On an unsupported architecture, srt can still sandbox a process without Unix socket blocking if the configuration sets `allowAllUnixSockets: true`.